Implementing an embedded or managed Zoom meeting app and implementing a meeting bot or recorder are handled as separate workflows in the Zoom Plugin, the Zoom developer plugin in anthropics/knowledge-work-plugins. A developer building the meeting app enters through `skills/build-zoom-meeting-app/SKILL.md`, while one building the bot or recorder enters through `skills/build-zoom-bot/SKILL.md`.